**`rbac_groups/{rbac_group_id}/members/{user_id}` with DELETE**

This Admin API path, called with the `DELETE` method, drops one member from one group in a Claude Enterprise organization:

```
DELETE /v1/organizations/rbac_groups/{rbac_group_id}/members/{user_id}
```

The path identifies both the group and the user, and the request needs an Enterprise Admin API key with the `write:rbac_groups` scope. One kind of group is excluded. A `scim` group is provisioned by your identity provider, which owns its membership, so the removal has to be made in the identity provider and not through this endpoint.